An operations lead wants metrics and logs from Claude Code in the company's observability stack. He committed the switch to the repository's project settings so that everyone would pick it up, yet the dashboards stay empty.

The switch is `CLAUDE_CODE_ENABLE_TELEMETRY`. Set to `1`, it enables OpenTelemetry (OTel) data collection for metrics and logging, and it is required before configuring OTel exporters. Placement is his problem: Claude Code ignores this variable in project and local settings. It belongs in the shell, user settings, or managed settings.

```bash
export CLAUDE_CODE_ENABLE_TELEMETRY=1
claude
```

If he moves it into the `env` key of user or managed settings, sessions need a relaunch, because OpenTelemetry monitoring reads its variables once at startup.